**Case study: a reporting service that paid for cache entries nobody read**

Picture a service that answers questions about sales data through the Claude API. Every request holds fixed tool definitions, a context block refreshed once a day, and finally the database rows retrieved for one question, followed by the question. The team enabled automatic prompt caching, the top-level `cache_control` field that lets the system pick the cache breakpoint, and costs did not fall.

Two `usage` fields explained it. `cache_creation_input_tokens`, the count of tokens written to cache, appeared on every response. `cache_read_input_tokens`, the count served from cache, never covered the whole shared prefix. That pairing is the signature of automatic caching applied to a prompt with a unique tail.

The automatic breakpoint sits on the last cacheable block, which here came after the rows and the question. Those bytes never recur, so each request paid the write premium for content that was never read back, a pure surcharge. The remedy is an explicit marker where the shared portion ends.

A second limit surfaced during the fix. The prompt had parts changing at three rates: never, daily and per request. Automatic caching places exactly one breakpoint, so several stability boundaries require explicit markers. The team dropped the top-level field and marked two system blocks in the JSON body. Because tools render before `system`, the first marker covers them too.

```json
"system": [
  {"type": "text", "text": "<fixed instructions>", "cache_control": {"type": "ephemeral"}},
  {"type": "text", "text": "<daily context>", "cache_control": {"type": "ephemeral"}}
]
```

The rows and the question stayed in `messages`, unmarked.